**Planning memo: estimating sign-ups from our Claude connector**

To: growth and engineering leads
Re: letting people sign in with Claude (beta; behavior can change, and it might not be suitable for production use)

**What we stand to gain.** Offering Claude as a login has three benefits. People can become our users from inside Claude when they add a connector that has a Verified listing. Fewer should abandon registration, because they use their Claude account and skip creating a separate login. The account they end up with works from the connector and from our app or website alike.

**How the connector path runs.** A person adds our connector from its listing, or from a suggestion that appears in a chat. Claude shows a dialog box offering **Continue with Claude**. Our authorization server, the part of the connector responsible for login, signs the person in with Claude and creates the account. The person is returned to Claude, and the connector is already connected.

**What to subtract from the forecast.** The number of people who add the connector overstates the audience for this path. Some never see the dialog box, including members of Claude Enterprise organizations and people using the Claude mobile apps. Those groups shouldn't be counted as dialog-driven sign-ups.

**When counting can begin.** The dialog box is disabled for our listing until we ask Anthropic to turn it on, so sign-ups through it start only after that request is acted on.

**Prerequisite for engineering.** We must have a Claude Console organization on the first-party Claude API (`api.anthropic.com`) in order to build the integration.